Go and Python services running beside a SPIRE Agent have mature Workload API clients available, go-spiffe and py-spiffe. With such a client, a service can request a new JWT-SVID identity token from the agent socket right before each exchange with Anthropic, so what it presents for the Claude API is always unexpired. The Anthropic SDK makes that call itself when given a token provider, an option in every SDK language except Java.